Teachers at a secondary school keep grumbling to the IT coordinator, Hana, that Claude asks them to sign back in to their school Microsoft account every week or so. Some have set calendar reminders to do it on Monday mornings.

A connection made through Claude's Microsoft 365 connector normally expires after 90 days. When members are asked to reconnect on a regular cycle, much more often than that, the usual cause is a sign-in frequency policy in Microsoft Entra Conditional Access, the tenant's set of sign-in rules.

Hana can confirm it in the Microsoft Entra admin center: open Sign-in logs, choose User sign-ins (non-interactive), filter by an affected teacher, and open a failed entry. Its Conditional Access tab names the policy, and the code AADSTS70043 indicates a sign-in frequency policy.